# Decision guide: which regulatory details go into subsection 6.1

The clinical-trial-protocol skill in Anthropic's anthropics/healthcare repository drafts subsection 6.1 of a study protocol during Step 3. The regulatory details it calls for depend on the type of intervention and its status.

**Is the intervention a device?** The subsection states the device name, the manufacturer and its location, and the FDA classification as Class I/II/III with the product code. The status line then follows one of four branches:

- A 510(k) cleared device gets its K-number (the 510(k) number) and clearance date.
- A De Novo device gets its DEN-number and classification date.
- A PMA approved device gets its P-number and approval date.
- An investigational device gets the status of its IDE application (submitted, pending or approved) and the IDE number if applicable. IDE is the pathway the skill uses for devices.

**Is the device on the 510(k) pathway?** More is required. The protocol names the predicate device or devices, meaning those it is compared with, plus the manufacturer and predicate K-number. It argues substantial equivalence on three grounds: similar intended use, similar technological characteristics (materials, design, energy source) and similar performance data. Key differences from the predicate are listed with a justification that they don't affect safety or effectiveness.

**Is the intervention a drug or biologic?** The subsection gives the generic name, the trade name if applicable, and the manufacturer. An FDA-approved drug is listed with its approved indications and approval date. An investigational drug is listed with its IND number, if known, and IND application status, IND being the skill's pathway for drugs. Formulation details follow in either case: dosage form, strengths, active ingredients, excipients (inactive ingredients), appearance and packaging.